**`/rewind` and linked files in Claude Code**

`/rewind`, the Claude Code command that can restore or delete tracked files, changed how it treats links in version 2.1.216 (July 20, 2026). From that release it no longer restored or deleted files through symlinks or hard links found at tracked paths. It left those paths alone and reported how many paths it had skipped, so the user could see that part of the rewind was not applied.